**Directory sync is Off for us and the recommendation is On, so how come the Compliance API Security posture response rates it `passed`?**

Look at `status`. It is most likely `failed_check_accepted_risk`, which means the automatic check fails while an accepted risk is in effect, and that status carries the rating `passed`.

```json
"status": "failed_check_accepted_risk",
"rating": "passed",
"current_value": "Off",
"desired_state": "On"
```

Automatic controls have three other statuses with that rating: `passed` (the current value meets the recommended one), `matches_profile` (the two are equal) and `exceeds_baseline` (the current value is stricter). Only those three say the check succeeded. A `passed` rating alone does not prove it, so read `status` whenever you need to separate real passes from accepted risks.